**Q: My agent needs three rounds of tool calls, so I capped it at three turns. It does the work, then ends with `error_max_turns` and no answer. What did I miss?**

You left out the final turn. In the Claude Agent SDK, the option `max_turns` / `maxTurns` (Python and TypeScript SDKs) caps the number of turns, where a turn is one pass through the agent loop. Count each turn with tool calls, plus one for the final text-only response. Without that extra turn, the run ends with a `ResultMessage` of subtype `error_max_turns` and no final response. For three turns with tool calls, the cap needs to be four, as in `max_turns=4`.